**Q: What per-token prices does Anthropic's cost optimization notebook use for each Claude model? Can I copy them into my code?**

The Claude Cookbook notebook "Cost Optimization on the Claude API," published August 9, 2026, lists these prices in dollars per million tokens:

| Model | Input | Output |
|---|---|---|
| `claude-fable-5` | $10 | $50 |
| `claude-opus-5` | $5 | $25 |
| `claude-sonnet-5` | $2 | $10 |
| `claude-haiku-4-5` | $1 | $5 |

You can copy them, but treat them as dated. They are a hardcoded snapshot of list prices at the time the notebook was written, and per-token rates are subject to change as new models ship or introductory pricing expires. The same caution covers the notebook's cache multipliers.